Saved logins in Claude, a beta feature rolling out gradually on Pro, Max, and Ultra plans in the US, are intended for the websites you want Claude to use when it signs in through its browser. They are not a replacement for your password manager. After you save a password, you have no way to view it, and you can't export it either.